Puzzle solutions were turning up word for word in the answers of a crossword-hint assistant built on the Claude API with search enabled. The developer had taken eval cases from published puzzles, and the system prompt asked the model not to search for solutions.

That request protects nothing. An eval's ground truth, meaning the expected answers that the grader compares against, has to be out of reach of the model under test by construction. A "don't look" line in a prompt is not a defence.

Check every route to the answers: files in the sandbox, a checked-out repository, leftover commit history, a grader prompt that the model can see, and, when the model has search, the open web. Here the web is the leak, so the developer needs cases whose answers are not online, or an eval setup in which the model cannot search for them.